**Where does Claude for Manufacturing keep the dashboard link, and why isn't it with the rest of our plant setup?**

Each URL goes in the `## Dashboards` block on the Open work page, one line per dashboard:

```
## Dashboards
- Fairview: Operations Command Center — https://claude.ai/artifact/…
- Fairview: Quality Register — https://claude.ai/artifact/…
```

The plugin keeps these lines out of the `## Plant context` block because changing that block takes two turns and an approval, which an unattended run cannot do. A dashboard URL is a pointer to the user's own page, not plant configuration, so the skill writes the line without an approval gate.